The level of internet access in a Claude Code cloud session is configurable by the user. A cloud session runs its task in an isolated virtual machine on cloud infrastructure, and some tasks there require network access. Installing packages and fetching data are two examples. For such tasks, the user sets how much internet access the environment has.